**Keeping a long Claude Code task going after you shut down**

A migration, a large refactor, or a full test suite can outlast the time you want to keep your computer on. Claude Code in the Claude Desktop app handles this with sessions that, by default, execute on infrastructure Anthropic manages, so quitting the app or powering off the machine doesn't end the work. These are cloud sessions. You get one in the Code tab by opening the environment selector as you start the session and picking an environment listed under **Cloud**.